Requests to Claude in Amazon Bedrock (the Messages API on the `bedrock-mantle` endpoint) go through a client made for that endpoint, available once the Bedrock-specific package or module of the Anthropic client SDK is installed. These lines create it for `us-east-1` in four languages:

```python
client = AnthropicBedrockMantle(aws_region="us-east-1")
```

```typescript
const client = new AnthropicBedrockMantle({ awsRegion: "us-east-1" });
```

```csharp
var client = new AnthropicBedrockMantleClient(new() { AwsRegion = "us-east-1" });
```

```go
client, err := bedrock.NewMantleClient(
	context.Background(),
	bedrock.MantleClientConfig{AWSRegion: "us-east-1"},
)
```

The names to look for are therefore `AnthropicBedrockMantle` (Python, TypeScript), `AnthropicBedrockMantleClient` (C#) and `bedrock.NewMantleClient` (Go).